**How many choices a clarifying question offers (Claude Agent SDK)**

Between two and four choices come with each clarifying question that Claude asks through the Claude Agent SDK. A single choice pairs a `label` with a `description`, as in this example:

```json
{ "label": "Introduction", "description": "Opening context" }
```

TypeScript applications may also see a third field, `preview`, which is optional, so code should check for `undefined` before rendering it. The choices sit in the `options` array of each question within the `AskUserQuestion` tool input.